Skiers ask a resort chatbot whether a mountain pass is open today, and some paste a link to the avalanche bulletin. The bot runs on Google Cloud Vertex AI with a fragile scraper behind it.

Claude's web search tool handles the first need. It is generally available (GA) on Vertex AI, though only as the basic `web_search_20250305`, without the `_20260209` dynamic filtering version. Microsoft Foundry Hosted on Azure has the same limit. Web search is also GA on the Claude API, Claude Platform on AWS and Foundry, while Amazon Bedrock does not support it.

Reading a pasted link calls for the web fetch tool, which neither Vertex AI nor Bedrock offers. Web fetch is GA on the Claude API, Claude Platform on AWS and Foundry, and Foundry Hosted on Azure takes only the basic `web_fetch_20250910`. To get both tools, the developer picks one of those three platforms.